# Test plan: negative cases for an in-house transparency log verifier

A team that writes its own verifier for Anthropic's Access Transparency transparency log (beta, read through the Compliance API) instead of running `axt-verify` needs tests that prove bad input is refused. The log is an append-only Merkle tree of access events. A *checkpoint* is the signed statement of its tree size and root hash, and a *leaf* is one event's entry.

| Fixture | Expected result |
| --- | --- |
| First line of the checkpoint differs by one byte from `axt.anthropic.com/<organization UUID>` | Reject before any other check runs |
| New checkpoint, with a required key absent from the verifier key set | Reject |
| New checkpoint, with no signature line for a required key | Reject |
| New checkpoint, where a required key's signature does not verify | Reject |
| New checkpoint, where no key is required (for instance, the build supports none of the algorithms) | Reject |
| Tree size below the saved size | Fail |
| Tree size equal to the saved size, root hash different | Fail |
| Tree size larger, RFC 9162 consistency proof does not link saved size and root to new size and root | Fail |
| Verified event re-served with another index, other leaf bytes, or no index | Fail |
| Event newly appearing without an index while the organization is enrolled | Fail |

Required keys are determined from the signing dates in Anthropic's Published key fingerprints table. One fixture must pass: events served with no index on the very first run count as pre-log history.

Extend the suite whenever a new leaf version (the fixed field set named by a leaf's first byte) is defined. The verifier needs that version's fields, and the rule for choosing which entries to rebuild, before the organization's log begins writing it.